A business manager tells Samuel, the company's AI governance counsel, that a data protection agreement with their analytics vendor is already signed, so the AI clauses surely need no further look. The vendor-ai-review skill in Anthropic's ai-governance-legal plugin, published in the claude-for-legal repository, takes a different view. When a DPA is already in place, the vendor AI review complements it and does not substitute for it. The skill's reasoning is that the two documents cover different ground: the DPA governs data protection obligations, while the AI terms govern model-specific rights and risks. Both therefore need to be reviewed. Samuel can tell the manager this and run `/ai-governance-legal:vendor-ai-review` on the AI terms. If the vendor has a DPA but no AI addendum, the skill also calls for an AI addendum gap check.